Sometimes the Claude Compliance API Activity Feed has no client address for a memory event. For the activity types `platform_memory_created`, `platform_memory_updated`, `platform_memory_deleted` and `platform_memory_store_created`, that absence is expressed as `0.0.0.0` in `ip_address`. It cannot be used to tell an action by Anthropic from one by the user, since it signals only the missing address.